**Q: Why would a code review company care whether the model can say how sure it is? A bug is a bug, isn't it?**

For cubic, the reason is that teams differ. cubic is a code review platform that chose Claude Sonnet 4 in part for its well-calibrated confidence, meaning its stated confidence tends to match how often it is right. Co-founder Allis Yao explained in Anthropic's case study on the company: "Different teams have different tolerances for what they like or what they don't." She went on: "Having a model that can say 'I'm very confident in this but less confident in that' is really important." The case study presented this calibration as matching the needs of different teams.